A wedding-planning platform brings florists into Slack channels as guests, and Claude normally stays silent while they are present. Following a Terraform apply, Claude replies in a channel where a florist is still a member.

The likely cause is a missing line. In Claude Tag, a beta for Claude Enterprise organizations, `guest_policy` is one of five settings that the `anthropics/anthropic` provider clears when `settings` omits it. A channel or workspace that stored `restrict` loses it and inherits the setting instead, which can let Claude answer while a Slack guest is in the channel.

The fix is to declare `guest_policy` in the resource's `settings`. Copying its shape from an API request won't do, because settings that are objects in the API take a different form in Terraform. The Terraform Registry lists that form with each resource's arguments.